**Returning a computed value to Claude**

Once the application has run the calculator, Claude needs both the output and a link to the request it answers. The April 3, 2024 Claude Cookbook calculator recipe, using the Anthropic Python SDK, copies the `id` from Claude's `tool_use` block (the tool request) into `tool_use_id` and sends the output under the `user` role. The block that wraps these values has the type `tool_result`:

```python
{"role": "user", "content": [
    {"type": "tool_result", "tool_use_id": tool_use.id, "content": tool_result}
]}
```